Tomás manages networking for a software consultancy whose Claude Code runners go through a proxy the company hosts itself. The team now wants to boot one runner per session, and he needs each new machine to learn the proxy's address.

In Claude Code self-hosted environments (public beta on Team and Enterprise plans), on-demand runners are started by the orchestrator, which runs a `spawn-runner` hook for each spawn request. With a self-hosted Agent Proxy, he adds `--agent-proxy-url` when starting it:

```bash
claude self-hosted-runner orchestrator \
  --environment-secret-file /etc/claude/environment-secret \
  --hooks-dir /etc/claude/hooks \
  --agent-proxy-url https://<proxy-host>:8443
```

The hook then receives the proxy's address as `SELF_HOSTED_RUNNER_AGENT_PROXY_URL`. Passing it on is the hook's job: it must set that variable on each runner it starts. Order matters on a new setup, where the runner egress rule should be in place before the first runner starts.